**curl for validating a vault MCP credential**

*Need a curl one-liner to validate an MCP OAuth credential in a Claude API vault. What JSON goes in the body?*

No JSON is needed. The call is an empty POST, with the vault and credential identified in the URL. The endpoint is in beta, so the request carries the Managed Agents beta header:

```bash
curl https://api.anthropic.com/v1/vaults/$VAULT_ID/credentials/$CREDENTIAL_ID/mcp_oauth_validate \
    -X POST \
    -H 'Content-Length: 0' \
    -H 'anthropic-version: 2026-10-21' \
    -H 'anthropic-beta: managed-agents-2026-04-01' \
    -H "Authorization: Bearer $ANTHROPIC_API_KEY"
```

`Content-Length: 0` marks the empty body, and your API key travels as a bearer token in `Authorization`. Set `VAULT_ID` to the vault holding the credential and `CREDENTIAL_ID` to the credential being probed against its MCP server.